Traffic from the SDK client for the Claude Managed Agents beta on Amazon Bedrock goes to a regional AWS address, `https://bedrock.{region}.amazonaws.com/anthropic`, where `{region}` stands for an AWS region name. Confirm that Claude Managed Agents is available in the region you intend to use. During environment setup, alongside the IAM role credentials that sign requests, put that region in the `AWS_REGION` environment variable.